**Q: How fast does Tidio's Lyro reply in chat, and does it treat email any differently?**

In live chat, Lyro, Tidio's Claude-powered AI agent, delivers responses to common questions within 5-20 seconds, according to Anthropic's customer story. Email support is handled differently, because those messages tend to be complex issues that require specific actions, and Lyro relies on Claude's reasoning to work through them. Tidio CTO Marcin Gwizdała credited one capability in particular: "Function calling in Claude models helped understand constraints and make plans." He spoke of Claude models in general and didn't name a version.